**Q: I figured a balances-only run in Tres Finance is read-only and changes nothing in our org. Am I right?**

No, a balances-only run still writes data. In Tres Finance, a commit is the job that pulls on-chain data for onboarded wallets, and the balances-only mode is chosen by setting `balancesOnly` to `true` in the `triggerCommit` mutation. The tres-data-collection-commit skill in the TRES Finance plugin for Claude Code notes that, even in this mode, Tres updates the per-wallet balance snapshots. The only thing it skips is transaction ingestion. Full data collection, set with `balancesOnly` as `false`, collects the full transaction history along with current balances.